A salesperson or customer success manager who wants one status per customer, plus a short list of next moves, can have Claude Cowork produce it. The output is a color rating (red, yellow or green) and two actions for the current week, drawn from the account's usage data, its support tickets, its NPS responses and its success plan. This Sales workflow in Cowork is called account tracking.